**Agents won't apply under a key that spans the organization**

When the Anthropic Terraform provider can't manage an agent, vault or memory store on the Claude API, look at how the key is scoped. A personal or service account key scoped to the whole organization is treated as an organization-level credential, and Claude Managed Agents resources are closed to it. Naming a workspace that the key can use lifts that limit. Service accounts, workspace service accounts and federation resources remain out of reach for the key and need an `org:admin` token. The provider block argument that names the workspace is `workspace_id`.